# Five misconceptions about Claude's OpenAI SDK compatibility layer

Anthropic's compatibility layer lets an official OpenAI SDK send Chat Completions requests to the Claude API. These beliefs about it are wrong.

**"It is marked stable, so it is the recommended production path."** The feature is stable on the Claude API, and Anthropic intends it to keep working without breaking changes. Its main purpose is still testing and comparing model capabilities with few code edits. For most use cases it isn't considered production-ready or long-term, and the native Claude API gets priority. The native API is also where Anthropic directs developers for the full feature set: PDF processing, citations, thinking and prompt caching.

**"No error means the field took effect."** `reasoning_effort` is ignored, and most other unsupported fields are dropped just as quietly. Audio and file inputs are a loud exception, since an `input_audio` or `file` content part produces a 400 error.

**"`strict` makes tool arguments valid."** In function calling, `strict` is ignored, so the tool use JSON may stray from the schema supplied. Enforcement comes from structured outputs in the native Claude API.

**"A tool call can always be forced."** Some models answer a `tool_choice` of `"required"`, or one naming a function, with a 400 error. `"auto"` is the value to send instead.

**"A system message applies from the point where it was inserted."** The layer pulls every system and developer message out of the conversation and concatenates them into Claude's top-level `system` field. Adding instructions partway through calls for mid-conversation system messages, a native Claude API feature. Prompt caching is likewise unsupported in the layer.